**Q: I've inherited an older SAPUI5 app and need to bring it up to date. Is there anything in the claude.com plugin marketplace for that?**

Yes. UI5 Modernization is a plugin listed on the claude.com plugin marketplace, and its listing describes it as a complete toolkit for modernizing SAPUI5 and OpenUI5 applications. It works in two ways. One is a structured five-phase workflow that upgrades a whole app, launched with `/modernize-ui5-app`. The other is a set of 19 specialized fix skills, each aimed at a specific category of UI5 linter rules, which you can invoke individually for targeted fixes. The plugin requires a UI5 project with `ui5.yaml` and a clean git working directory.